**Planning exercise: assigning ports and routes for a Claude Enterprise MCP tunnel**

Suppose an inventory service runs on one internal host and offers four things: an MCP endpoint, OAuth endpoints (metadata, token, and registration), a health check, and metrics. The team wants members to use it from Claude through an MCP tunnel.

First locate the part under your control. Data travels from the member's app to Anthropic through Anthropic's content delivery network (CDN), then from Anthropic across the CDN and through the tunnel client's connection to your proxy, and finally from the proxy to the MCP server. For that last hop the proxy decrypts the request and forwards it along a route.

A route exposes all paths on its internal host and port, which drives the layout:

| Endpoint | Authentication | Placement |
| --- | --- | --- |
| MCP endpoint | OAuth required | Routed port |
| OAuth metadata, token, registration | May stay open | Routed port |
| Health check | None | Port with no route |
| Metrics | None | Port with no route |

OAuth is needed because the tunnel doesn't authenticate to MCP servers. Implement it as the MCP authorization specification describes, then check whether OAuth sign-in through the tunnel needs setup too. Until the MCP endpoint has sign-in, it counts as an unauthenticated endpoint and stays on an unrouted port.

Internal traffic matters as well. Since the proxy accepts callers without authenticating them, a batch job that can reach the proxy can reach the inventory server.

The last choice is the route's scheme. `http://` sends the proxy-to-server hop without encryption. If the network needs encryption beyond the proxy, choose `https://` and add the certificate authority (CA) setting that such routes need in the proxy settings.